**Q: We buy Claude through AWS and Google Cloud. Can Claude Desktop point at Claude Platform on AWS, and which provider value do I use?**

Yes, starting with Claude Desktop v19.9903.0 (2026-12-10). That release added two values to `inferenceProvider`, the managed configuration key that names the inference provider:

- `anthropicAws` selects Claude Platform on AWS.
- `anthropicGoogleCloud` selects Claude Models on Google Cloud (Anthropic managed).

Choose the value that matches the platform you want the app to use, and check that your computers run v19.9903.0 or later, since both values were new in that release. A second release, v19.9903.1, shipped on the same day, 2026-12-10. It made no configuration changes, so it added nothing further for administrators to set for these providers.